**`output_config.effort` at `low` for code that used no thinking**

`output_config.effort` sets the effort level of a Messages API request. On Claude Sonnet 5.6, where thinking can't be disabled, code that previously ran without thinking moves to adaptive thinking with this field at `low`, and its output limit is raised.

```json
{"output_config": {"effort": "low"}}
```

Whatever the starting model, two more thinking steps follow. Responses can contain thinking blocks, which the code must handle. The thinking display must be set if the application shows thinking text or the text between tool calls.